An engineering manager wants to hand an exploratory testing session in TestDino to Alice. He knows her email address, alice@example.com, but has never seen her user identifier and doesn't want to look it up.

The email address is enough. In TestDino's session tools, the parameter for the assigned person is `assigneeUserId`, and despite its name it accepts either a user ID or an email address. The testdino-sessions skill, in the TestDino plugin of the anthropics/claude-plugins-community repository, records this detail and lists "assign a session to alice@example.com" as a good request.

For an existing session, the change goes through `update_session`, with `assigneeUserId` set to `alice@example.com`. Had the manager known Alice's user ID, that value would be accepted in the same parameter.